**Q: I heard there are free credits for Claude Security. How much, do we qualify if we bought Claude Enterprise on AWS Marketplace, and can we save them up for one big month?**

You qualify: the launch offer covers Claude Enterprise organizations, including those purchased through AWS Marketplace. It provides up to $25,000 in promotional credits for usage of Claude Security (in beta) in each of two consecutive months, through December 31, 2026.

Saving them up isn't possible, because credits left unused in one month don't carry over to the next. The months also aren't calendar months. Each one runs from your organization's start date to the same date in the following month.